A discovery agent can skip known non-issues if it reads an up-to-date `THREAT_MODEL.md` stored with the code before it starts searching. Non-exploitable bugs are easier to separate from actual exploits when trusted inputs, for example config files or authenticated clients, are written down. A policy need not be rebuilt from scratch when many open-source dependencies already publish one, as vLLM does in `security.md`, SQLite in "Defense Against the Dark Arts" and ImageMagick in its security policy. These three practices come from Anthropic's May 2026 guide "Using LLMs to secure source code".